"Where in this definition does my GitHub secret go?" asks a developer at a wedding-planning marketplace. He has drafted an agent that should open pull requests and keeps looking for a credential field next to the server address.

In Claude Managed Agents (beta, header `managed-agents-2026-04-01`), the agent definition holds the GitHub MCP server's URL and no authentication token. Declaring the server takes two matching entries in the Python `client.beta.agents.create` call:

```python
mcp_servers=[
    {
        "type": "url",
        "name": "github",
        "url": "https://api.githubcopilot.com/mcp/",
    },
],
tools=[
    {"type": "mcp_toolset", "mcp_server_name": "github"},
],
```

The `mcp_servers` entry says where the server is. The `mcp_toolset` entry in `tools` points at it, with `mcp_server_name` repeating the name `github`. The GitHub token used to clone and push is supplied later, as `authorization_token` on the session's `github_repository` resource.